A front-end developer at a tutoring company has been handed a half-finished browser check that uses Zoom's Probe SDK, and she wants to know which objects the library is built around before she reads any further code.

The partner-built Zoom plugin for Claude, kept in the GitHub repository anthropics/knowledge-work-plugins, has a `probe-sdk` skill whose Probe SDK Reference Map answers this. It lists two core classes for the Zoom Probe SDK:

- `Prober`
- `Reporter`

With only two classes to look for, she can search the inherited project for those names and see where each is used. The map names the classes without describing their members, so she takes the details from the API reference it points to, https://marketplacefront.zoom.us/sdk/probe/index.html.